**An extra 1 GiB and a backend name**

Enabling the preview Files API on Kubernetes costs a self-hosted Claude Managed Agents server 1 GiB more memory. From the chart's default, that means a request of `2560Mi` and a limit of `7Gi`. The server must also learn where the files go: Azure needs `account` and `container`, `s3` needs `bucket` and `region`, and `gcs` needs `bucket`.

```yaml
server:
  resources:
    requests: {memory: 2560Mi}
    limits: {memory: 7Gi}
  config:
    files:
      store:
        backend: azure
        azure: {account: acmecmafiles, container: files}
```

Apply the edited server values file afterward. The key that selects the backend is `server.config.files.store`.